**Do tool descriptions count as prompts for audit purposes?**

*I treat tool descriptions as plumbing and never touch them during a Claude model upgrade. Same for our skills. Fine?*

Include both in the audit. The outdated patterns that build up in a main prompt tend to appear in tool descriptions and skills as well.

Read them for the same things you'd look for elsewhere: over-specific instructions added to compensate for an older model, such as "verify twice," "be maximally thorough," a mandatory step-by-step procedure, or a hand-rolled reasoning scratchpad. A newer Claude model follows that kind of instruction literally, which means extra tool rounds and extra writing with no accuracy gain. Check them against the model you run now and after each model change.